**Yesterday I exported my AWS profile's credentials into the shell so the Claude Managed Agents client on Bedrock could find my role. Now they've expired, and changing `AWS_PROFILE` does nothing. What gives?**

In the shell where you exported them, those credentials take priority over `AWS_PROFILE`, so changing the profile variable won't replace them. Once they expire, run the export command again and restart your program. The command needs AWS CLI version 2, and `my-profile` stands for your profile's name:

```bash
eval "$(aws configure export-credentials --profile my-profile --format env)"
```

This export is the second remedy when the client for the Claude Managed Agents beta on Amazon Bedrock can't get your IAM role's credentials. The first is upgrading to the latest SDK version, so try that if you skipped it.